Sofia's results renderer crashes on some searches and works on others. She wrote it assuming that every text search by her agent returns matching text, and sometimes only file names come back.

The `Grep` tool in the TypeScript Agent SDK returns a `GrepOutput` whose shape varies by `mode`. With `"files_with_matches"` it is a file list, with `"content"` it is content with matches, and with `"count"` it is the number of matching lines per file. Only `numFiles` and `filenames` are always present. Every other field is optional, including `mode` itself, so her renderer should test for `content` before using it.

```typescript
type GrepOutput = {
  mode?: "content" | "files_with_matches" | "count";
  numFiles: number;
  filenames: string[];
  content?: string;
  numLines?: number;
  numMatches?: number;
  totalFiles?: number;
  totalLines?: number;
  appliedLimit?: number;
  appliedOffset?: number;
  timedOut?: boolean;
  stoppedByMessage?: boolean;
};
```